Gate 2 of the QuickDesign skill (anthropics/claude-plugins-community) applies when a banana edit, an image edit made with Nano Banana, feeds into Seedance reference-to-video (R2V). Claude generates the edit, stops, displays it with a short caption such as "Reference for Seg N — does this match what you want?", waits for an explicit response, and only then runs Seedance R2V. Two exceptions exist: the user has just seen a generated reference in the same turn and said "yapalım" or "go", or has explicitly told the agent in this session "auto-proceed without showing me references".